After a rebrand, the IT administrator who is an owner of a nonprofit's Claude organization wants the new look preselected for staff. He tries, and gets the message "This design system can't be the default yet".

A design system, Claude's reusable record of a brand's colors, type and components, has to be shared with everyone before it can become the default. He first sets its audience in **Share** to **Anyone at [your organization]** and confirms. Then he has two ways to finish: turn on **Default design system** in Share, or choose **Set as default** next to it in Settings > Design systems.

An organization has one default, so setting the new one replaces the pre-rebrand default. Only an owner of the organization can do this. Design systems are in beta on Pro, Max, Ultra, Team and Enterprise plans.